**Null, empty and type values in the Amazon Bedrock memory store example**

Two `null` values, one empty object and two type strings appear among the fields of the sample Managed Agents memory store (a named container holding agent memories) returned by the beta Amazon Bedrock call `GET /anthropic/v1/memory_stores/{memory_store_id}`. The nulls belong to `archived_at` and `resource_arn`, and `{}` belongs to `metadata`. The string `"managed"` is the `type` inside `backend`, while `"memory_store"` is the top-level `type`.

```json
{
  "archived_at": null,
  "backend": {
    "type": "managed"
  },
  "metadata": {},
  "resource_arn": null,
  "type": "memory_store"
}
```